Every Monday, Sofia finds that the weekend's merges have left her long-running branch in conflict with main, often in the dependency lockfile. Untangling that file line by line is the worst part of her morning.

PR Steward can take this on. It is an agent that works on the GitHub pull requests you open, in repositories where it's turned on, and it attempts to resolve merge conflicts. With no instructions from Sofia, it merges the base branch, the one her pull request targets, into her branch when there's a conflict. It can also merge the base branch when her branch is only behind. For lockfiles and generated files, its default is to regenerate them.

The defaults describe what PR Steward aims to do, and instructions saved at `.claude/skills/steward/SKILL.md` change most of them for the whole repository.